To learn whether a tool call in a Claude Managed Agents session was allowed, held for approval or refused, read the event that records the call. Whichever permission policy is in force, the result of the check is given as `"allow"`, `"ask"` or `"deny"` in the `evaluated_permission` field. You will find it on `agent.tool_use` events, on `agent.mcp_tool_use` events for MCP server tools, and on `agent.custom_tool_use` events for tools that your application runs. Do not assume it is always present on the last type, since some `agent.custom_tool_use` events omit it.